**Our registry tokens expire fast. Static `headers` for Claude Code plugin downloads won't work. Options?**

Use `headersHelper` instead of `headers`. It names a command that Claude Code runs, and the JSON object the command prints becomes the headers for the place where you set it. That suits a short-lived value, such as a token your registry generates on request.

You can set it on the marketplace's `url` source or on a plugin's entry in `marketplace.json`. Both require Claude Code v2.1.238 or later, and a `marketplace.json` entry with a helper also needs `"strict": false`.

```json
"headersHelper": "/opt/bin/mint-registry-token.sh"
```

A script that mints a bearer token would print:

```json
{"Authorization": "Bearer eyJhbGciOiJSUzI1NiJ9"}
```